An online bookstore's infrastructure engineer needs to admit a handful of Anthropic service accounts to a Google Cloud project, but the policy in force accepts only whole organizations. The project will host customer-owned storage for Enterprise Frontier Safeguards (EFS, in beta), a bucket in the store's own account holding a Claude workspace's Sealed Safety Data.

The constraint is `constraints/iam.allowedPolicyMemberDomains`, and there are two ways forward:

- On this project, enforce `constraints/iam.managed.allowedPolicyMembers`, which lists single accounts, with the store's own organization and the required accounts. Then override `constraints/iam.allowedPolicyMemberDomains`.
- Take the constraint off this project, apply the Terraform setup file, and put the constraint back.

The second route recurs: it must be repeated at any later apply that adds or replaces a grant. The required accounts are Anthropic's seven EFS service accounts and the project's Cloud Storage service agent. Policy changes need up to 15 minutes.